**Can the org announcement in Claude Desktop be a popup, or is it always a card?**

It can be either. In Claude Desktop on 3P, the `organizationAnnouncement` key (available since 5.1231.0), which shows everyone one closable message from your organization, has a `placement` attribute with two values:

- `inline` is the default. The message appears as a card on the start screens of Claude and Code.
- `modal` shows the message as a dialog over the whole window.

If you leave `placement` unset, users get the card. For the popup, set it explicitly:

```json
{
  "organizationAnnouncement": {
    "title": "Office closed Monday",
    "body": "Support resumes on Tuesday.",
    "placement": "modal"
  }
}
```